Every Monday morning, developers at a fintech startup complained that their Claude Code sessions on the company's self-hosted runners were slow to start. The site reliability engineer suspected a bottleneck in launching runners, but he had only scattered logs to go on.

The orchestrator's metrics can test that suspicion. Claude Code 2.1.348, released December 15, 2026, added self-hosted runner orchestrator metrics that show two things:

- when every `spawn-runner` hook slot is busy
- failures that could not be reported to Anthropic

After upgrading to 2.1.348 or later, he can watch the first during the Monday rush to see whether all `spawn-runner` slots are occupied when the delays occur. The second lets him see, from his own side, failures that never reached Anthropic.